"Accessing Claude with the API" is the opening section of the Claude Academy course "Building with the Claude API". It has eight lessons: Accessing the API, Getting an API key, Making a request, Multi-Turn conversations, System prompts, Temperature, Response streaming, and Structured data. A quiz on accessing Claude with the API follows the last lesson.